# Self-test: true or false on Claude token counting availability

Token counting lets a developer learn a prompt's input token total before sending it to Claude. Decide whether each statement is true, then read the answer.

**1. On the Claude API, only the newest Claude models can count tokens.**
False. The Claude API offers token counting for the Messages API with all models.

**2. Both Google Cloud offerings support token counting for every model.**
True. Claude Models on Google Cloud (Anthropic managed) and Claude Models on Google Cloud (Google managed) each provide it for the Messages API with all models.

**3. Claude Platform on AWS and Microsoft Foundry restrict token counting to a short model list.**
False. On both platforms, Messages API token counting extends to all models, as it does on Amazon Bedrock.

**4. "Amazon Bedrock" and "Amazon Bedrock (bedrock-runtime)" have identical token counting support.**
False. They are treated as two platforms. Amazon Bedrock covers all models, while Amazon Bedrock (bedrock-runtime) covers fewer: Claude Opus 4.6, Claude Opus 4.5, Claude Sonnet 4.6 and Claude Haiku 4.5.

**5. Token counting qualifies for zero data retention (ZDR) with no exceptions.**
False. The `/v1/messages/count_tokens` endpoint is ZDR eligible, but restrictions apply to Covered Models. An accurate summary mentions both the eligibility and the restriction.

**6. Token counting is eligible for HIPAA readiness.**
True. HIPAA eligibility applies to the same `/v1/messages/count_tokens` endpoint.

**7. A count taken with one model ID is valid for any other model.**
False. The endpoint uses the tokenizer of the `model` that you pass. For example, Claude Fable 5.2 counts a prompt roughly 30 percent higher than models before Claude Opus 4.7 do, with the exact increase depending on content.